To lower the chance of internal XML tags showing up in what Claude Sonnet 5.5 writes for users, review the prompt for sentences that forbid thinking, such as "answer without thinking." Instructions of that kind raise the likelihood of those tags in visible output. The cleanup applies whenever the request runs the model without up-front thinking, which on the Claude API means it sends `thinking: {"type": "between_tools"}`.